**Placing an AI task between familiar and novel**

A task for a generative AI model can be judged by how closely it matches patterns the model has encountered often. Explaining a common concept follows a well-worn path, while work on something new sits toward novel territory. Because the model generates text by predicting which word tends to come next, a task's position between those two ends matters. Claude Academy's AI Capabilities and Limitations course calls this range the Next Token Prediction continuum.